`/architecture` is a slash command in the engineering plugin of Anthropic's knowledge-work-plugins repository. It creates or evaluates architecture decisions. Its output is a structured ADR (architecture decision record) containing an analysis of the options, their trade-offs and a recommendation. The design question can follow the command directly:

```
/architecture Should we use a message queue or direct API calls between services?
```